# Pull request: add `declare_tools.py` for our internal MCP server

**What this does.** The script creates a Claude Managed Agents (beta) agent whose tools mirror those of our ticketing server, which speaks MCP (Model Context Protocol). Each MCP tool is declared as a custom tool, meaning a tool that our self-hosted worker runs on the agent's behalf.

**Dependencies.**

```bash
pip install "anthropic[mcp]" "mcp>=1.24"
```

The version floor is deliberate. We import `streamable_http_client` from `mcp.client.streamable_http`, and releases of `mcp` older than 1.24 spelled that function `streamablehttp_client`.

**The conversion.** Three fields move across one to one: `name` stays `name`, `description` stays `description`, and `inputSchema` becomes `input_schema`.

```python
from typing import Any, cast
from anthropic.types.beta import BetaManagedAgentsCustomToolParams
from mcp import types


def to_custom_tool(tool: types.Tool) -> BetaManagedAgentsCustomToolParams:
    return {
        "type": "custom",
        "name": tool.name,
        "description": tool.description or tool.name,
        "input_schema": cast(Any, tool.inputSchema),
    }
```

When the server gives a tool no description, the `or` substitutes the tool's name. The `cast` only satisfies the SDK's typed parameter and leaves the schema dictionary untouched.

**Where to run it.** The script builds its client as `AsyncAnthropic()`, so it authenticates with the Claude API key in `ANTHROPIC_API_KEY`. Run it on the machine where we create agents, and keep it off the worker host. The worker has a different credential: it calls `AsyncAnthropic(auth_token=environment_key)` with the value of `ANTHROPIC_ENVIRONMENT_KEY`.

**Blocking item before merge.** The converter above returns no `permission_policy`. Reviewers who know the MCP toolset may expect `always_ask`, which is that toolset's default. These entries are custom tools, however, and a custom tool without a policy gets `always_allow`. Every wrapped tool needs its own `permission_policy` before we create an agent from this script.